**I supervise a group of clinic students and suspect one of them is buried while others are coasting. Can the deadline tracker show me who is carrying what?**

It can. The report produced by `/deadlines` in the legal-clinic plugin from anthropics/claude-for-legal includes a workload distribution table organized by owner student, meaning the student responsible for each deadline. Each student's row shows overdue, next 7 days, next 14 days and total active counts:

```markdown
| Student | Overdue | Next 7d | Next 14d | Total active |
|---|---|---|---|---|
```

A second table in the same form groups deadlines by practice area. At the end, the report lists unassigned deadlines and flags any active deadline whose `owner_student` is missing, so work belonging to nobody is visible too.